The booking page of a veterinary clinic retitles itself while your appointment agent captures the screen. You returned the picture along with updated tab details, yet Claude learned of the change only one step later.

This follows from a rule of the browser use tool (`browser_toolset_20260801`). The API renders your `browser_state` block as a Tab Context footer appended to a result's text. An image-only result, such as a bare `screenshot`, has no text, so nothing is rendered or remembered for it. The context surfaces on the next result that carries both text and a `browser_state` block.

To deliver the change on the same result, put a short text block beside the image:

```json
{ "type": "text", "text": "Screenshot captured." }
```

One exception applies. If the block reports a download event, the API adds download lines as a text block, and the footer follows them.